**The limit left over from the old request**

Moving a one-letter multiple-choice call from Claude Opus 4.5 to `claude-opus-5-6` means deleting the prefill, the closing `assistant` text, and revisiting the limit of `1` that went with it. The new request keeps explanation out of the reply through a system prompt that tells Claude to reason in its thinking and give just the letter. Those thinking tokens use up the same allowance, so the Python arguments become:

```python
max_tokens=1024,
system="Answer with only the letter of the correct option. Work it out in your thinking first. The reply is plain text with no Markdown and holds nothing but the answer.",
```

Java and PHP call this Messages API limit `maxTokens`; C# and Go use `MaxTokens`.